To know that a deployment works before any employee sees it, an admin can verify the connection, find out which Claude models the provider serves, and put each connector through a test. All of this happens ahead of rollout. Anthropic described these pre-rollout checks on June 22, 2026 as part of Claude Desktop for organizations on AWS, Google Cloud, and Microsoft Foundry.